Testing a target company's numbers and its outlook takes two sets of questions in a management presentation. On the numbers, the investor asks what changed in the margin bridge and why, which items are one-time or non-recurring, how capital expenditure divides between maintenance and growth, and whether working capital is seasonal. On the outlook, the investor asks about the budget or plan for next year, management's most and least confident assumptions, and the events behind a significant beat or miss. Anthropic's dd-meeting-prep skill labels these sets Financial Deep-Dive and Forward Look.